`code-standards`, a skill in the sample `code-quality` plugin from the plugin-structure skill of plugin-dev (anthropics/claude-plugins-official), sets naming conventions for five kinds of name. Variables use camelCase in JavaScript and snake_case in Python. Functions use camelCase and are named as descriptive verb-noun pairs. Classes use PascalCase, constants use UPPER_SNAKE_CASE, and module files use kebab-case.